**Q: I'm new to the Claude API's review cases. How do I tell which organization and workspace a case is about? Some have no workspace at all.**

Each case returned by the beta List Review Cases endpoint (`GET /v1/compliance/review/cases`) carries identifying fields. `type` is always `"compliance_review_case"`, and `id` is the case's unique ID, in the form `rvc_...`. `organization_id` is the UUID of the organization that sent the flagged messages, which is the organization the case belongs to. `workspace_id`, in the form `wrkspc_...`, identifies the workspace that sent them.

A missing workspace is normal. `workspace_id` is null when the messages have no workspace, and it can also be null for the default workspace. A null value therefore doesn't tell you which of the two situations applies, and your code should treat the field as nullable.